A memory-store mount error on a self-hosted Claude Managed Agents worker is written only to the logs of the worker host, so the client has to infer the failure from session events. The telling sign is a session that claims to be waiting while nothing is left to answer: no `agent.custom_tool_use`, and no `agent.tool_use` or `agent.mcp_tool_use` evaluated as `ask`. Such an error is the typical reason that a worker fails its claimed work item, and the session then shows a `session.status_idle` event with the stop reason `requires_action`.